# How the single-agent-loop skill delegates its work

Anthropic's `single-agent-loop-kit` repository on GitHub contains a skill called `single-agent-loop`. It moves a multi-agent system, in which a router or orchestrator delegates to specialist subagents, toward one agent loop that loads skills and tools on demand. The work is split into six step files, running from `steps/00-audit.md` to `steps/05-upkeep.md`, and every change is measured against the same eval before and after.

Those step files do not try to do everything themselves. Where an existing command does a job better than anything written in the skill, the steps hand off to it. Six commands are named for this purpose: `/claude-api build-eval`, `/claude-api hillclimb`, `/claude-api prompt-audit`, `/claude-api cost-optimize`, `/skill-creator` and `/skill-doctor`.

Two of them deal directly with evals, the sets of tasks that a system is scored on. In the skill's description, `/claude-api build-eval` builds an eval set or adapts an existing one. Its companion, `/claude-api hillclimb`, takes a prompt, a skill or a tool description and tunes it against an eval. The first produces the yardstick, and the second adjusts wording while using a yardstick to judge the result.

A session will not always have every command. The skill covers that case with one instruction to Claude: "If one of them is not available in the session, say so and do that part by hand from the step file." A missing command therefore does not halt the work, and it is not passed over in silence. Claude tells the person which command is absent and carries out that part manually, following the file for the current step.

The repository is labelled a reference implementation that is not maintained and not accepting contributions.